Lars works on speech and vision models at a university lab. A colleague is building a bot that sits in the lab's Zoom seminars, and Lars must write the code that consumes what it hears and sees. He needs to know what form the sound and picture arrive in, and through which interfaces.

According to the Meeting SDK Bot (Linux) guide in the partner-built Zoom plugin for Claude, a Zoom Meeting SDK bot receives the two streams separately. Audio comes as PCM data via `IZoomSDKAudioRawDataDelegate`. Video comes as YUV420 frames via `IZoomSDKVideoRawDataDelegate`. This is the fourth stage of the guide's flow, processing media streams, and it follows the stage in which the bot calls `IMeetingRecordingController::StartRawRecording()` and subscribes to raw audio and video. Lars's speech code should therefore accept PCM, and his vision code should accept YUV420 frames.